**What am I signing up for if I give `retention_age` a value?**

*Cautious operator of self-hosted Claude Managed Agents here. The key is absent today.*

With no value, which is the default, nothing is deleted. `risk_detection.retention_age` sets how long risk detection reviews and past checks are kept, and setting it starts deletion about a minute after you apply the change. That deletion can't be undone, and it continues if you turn risk detection off.

```yaml
risk_detection:
  retention_age: 672h
```

A value under `672h` behaves according to `risk_detection.serve`. If you wrote `serve: true`, the server doesn't start. If `serve` is unset and the server offers risk detection, it substitutes `672h` and still deletes data.